Worried about paying for content that the next model can't use, the developer of a piano practice journal wrote a filter. Whenever a student's conversation moves between Claude Opus 5.6 and another model, the filter strips out the thinking blocks, which hold a model's reasoning from earlier turns.

The filter isn't needed. When a conversation changes models, to or from Claude Opus 5.6, keep sending its full history. The API drops any thinking block that the receiving model can't read, and it doesn't bill for that block.

Keeping the history whole also matters for return trips. Claude Opus 5.6's reasoning doesn't carry over to any other model, but if the conversation switches back, Claude Opus 5.6 reads its own blocks again. A student's thread that goes from `claude-opus-5-6` to `claude-opus-5-5` and back should be stored and sent complete at every step.